A data scientist at a bank has just run the eval on the existing router-and-subagents system and must decide which numbers to keep as the starting point. Anthropic's single-agent-loop-kit scores every change on the same eval before and after, so this first measurement is needed before anything changes. The kit's `skill/templates/PLAN.md` template records it in the Evals section as the variant named `baseline`.

Five things go in: tasks complete, latency per task, tokens per task, model calls per task, and how far the score moved between reps, meaning repeated runs. She enters all five, not only the completion figure. Once the main eval is agreed and this baseline is measured, the Status box for the end of step 1 can be ticked.